**Calculating visual tokens for an image sent to Claude**

*How do I count an image's tokens? Python, please.*

Claude spends one visual token on each 28×28 pixel patch. Divide width and height by 28, round each up, and multiply: `⌈width / 28⌉ × ⌈height / 28⌉`. In Python:

```python
import math


def count_image_tokens(width: int, height: int) -> int:
    return math.ceil(width / 28) * math.ceil(height / 28)
```

A 1075×1520 image gives `39 × 55 = 2145`. Compare the result with the model's visual token budget: 1,568 on the standard resolution tier, 4,784 on the high-resolution tier. If the cost goes over that budget, Claude resizes the image until it fits.